Hand-written JSON strings litter a chess-commentary tool in Rust, whose author assembles each Claude request and digs the reply out manually. She wants typed code for calling Claude Opus 4.6 on Amazon Bedrock.

The Anthropic Rust SDK provides those types in `anthropic::types::messages`. `MessageParam::user` creates a user turn, and `MessageCreateParams::builder()` gathers the model, the token limit and the messages. The finished parameters go to `client.messages().create(params).await?`, and `message.text()` returns the reply text.

```rust
use anthropic::{
    platforms::bedrock,
    types::messages::{MessageCreateParams, MessageParam},
};

#[tokio::main]
async fn main() -> anthropic::Result<()> {
    let client = bedrock::ClientBuilder::from_env()
        .region("us-west-2")
        .default_header("anthropic-version", "bedrock-2023-05-31")
        .build()?;

    let model = "global.anthropic.claude-opus-4-6-v1";
    let params = MessageCreateParams::builder()
        .model(model)
        .max_tokens(256)
        .messages([MessageParam::user("Hello, world")])
        .build();
    let message = client.messages().create(params).await?;
    println!("{}", message.text());
    Ok(())
}
```

The `default_header` line is required because the model is numbered 4.6 or lower.